A user may request a data profile with no warehouse connected and no file attached. Claude's instructions in that situation are to ask for one of two things: a table name, with the warehouse connected, or an uploaded file. Should the user describe the table's schema, Claude is to advise on which profiling queries to run. This fallback is written into the `/explore-data` skill of Anthropic's data plugin, in the GitHub repository anthropics/knowledge-work-plugins.